The reserved control agent of the Claude Tag connection check, the check the console runs when a gateway is connected, is never matched by an `organization_principals` entry in the gateway sample (anthropics/claude-tag-wif-gateway-sample). It therefore cannot inherit the organization's services, and its exact pin has to stay in the config. A token for an agent in any other organization fails to match the organization prefix and is rejected with 403, the behavior that the connection check's wrong-subject probe verifies.